An event coordinator wants each client company listed with the email addresses of the people who work there, and the developer helping her hopes to do it in one request. The Salesforce REST API reference in Anthropic's claude-tag-plugins repository handles this with a child relationship subquery in SOQL, Salesforce's query language:

```
SELECT Id, (SELECT Id, Email FROM Contacts) FROM Account
```

The inner `FROM` takes the relationship name, not the object name. That name is usually the plural, as with `Contacts`, and custom ones take the form `ChildObjects__r`. To find the exact name, the developer runs describe on the parent object and reads `childRelationships[].relationshipName`. Child subqueries can nest up to 5 levels, whereas older API versions allowed only 1.